A paralegal has marked up a draft agreement and now wants one comment reworded, two old marks deleted and a defined term highlighted. The `interact` tool in the view-pdf skill, part of Anthropic's pdf-viewer plugin, has four annotation actions for this. `add_annotations` adds new markup. `update_annotations` modifies existing annotations and requires the annotation's id and type, so Claude uses it for the reworded comment. `remove_annotations` deletes annotations given an array of ids, which clears the two old marks. `highlight_text` finds text automatically from a query and highlights it. The skill prefers `highlight_text` over manual rects, the rectangles otherwise specified by hand, for text markup, so Claude would pass the defined term as the query.